An engineering manager has booked a sprint to shorten tool descriptions, assuming that a dozen tools must be what makes her agent's requests so heavy. Nobody on the team has measured which part is actually large.

A worked case on the Claude API shows why measuring comes first. In the Claude Cookbook's Cost Optimization example (August 9, 2026), a claims-adjuster agent's static prefix, meaning its system prompt plus tools, measured 13,027 tokens. The system prompt was 30,395 characters because it embedded a full underwriting manual of about 12K tokens. The 12 tool definitions came to only 3,342 characters of JSON.

Those figures belong to that agent, so her team should take its own. In Python, `len(SYSTEM_PROMPT)` and `len(json.dumps(TOOLS))` compare the two parts in characters, and `client.messages.count_tokens` with `system` and `tools` gives the combined token count.